An office IT technician prepares Windows laptops with a script that pulls each application from the Windows package manager. Developers have asked for Claude Code, and she wants to add one line to that script. She also needs to know whether it creates upkeep later.

Claude Code is available through WinGet under the identifier `Anthropic.ClaudeCode`:

```powershell
winget install Anthropic.ClaudeCode
```

There is upkeep, because WinGet installations of Claude Code do not auto-update. To get the latest features and security fixes, someone has to run the upgrade periodically:

```powershell
winget upgrade Anthropic.ClaudeCode
```

She adds the install line to her setup script and puts the upgrade line in her regular maintenance routine. The native install, by contrast, updates automatically in the background.